**New to this kit. Before guessing at why our CI runners are failing, where does the oncall-kit example say to look for causes people have already found?**

It points to `lessons.md`. The Known causes part of the fictional runner-infra triage reference in Anthropic's oncall-kit consists of a single instruction: "Check `lessons.md` for entries tagged `#runner-infra` before theorizing." The example lists no causes of its own under that heading. The order is the point of the instruction, with the tagged entries read first and new theories coming afterward. It fits the loop described in the kit's README, where Claude writes down what was learned after an incident so that the next one starts smarter.